A freight-tracking company runs its Rust services in a public cloud and wants to reach Claude through that provider. The engineer assigned to it has added the `anthropic` crate and is unsure where the provider-specific setup lives.

The Claude API Rust SDK (in beta) treats each supported cloud platform separately: the platform has a Cargo feature to enable and its own client under `anthropic::platforms`. For Amazon Bedrock, for example, the feature is added like this:

```bash
cargo add anthropic --features bedrock
```

To see how a given platform's client is set up, open `src/platforms/<module>/mod.rs` in the crate, replacing `<module>` with the module's name, such as `bedrock_mantle`. After installation the crate's source sits under `~/.cargo/registry/src/`. The list of supported platforms is on the SDK's documentation page at `https://platform.claude.com/docs/en/cli-sdks-libraries/sdks/rust.md`.